**A parts assistant that should remember why it chose**

A bicycle repair chain wants an assistant that looks up spare parts, weighs what it finds, and checks another shop's shelves if needed. The developer's prototype writes its own notes file after every lookup and pastes it into the next message, so that earlier logic isn't lost when a mechanic asks a follow-up question.

On Claude Platform, thinking (Claude's reasoning about a task) addresses both needs. An agent built with thinking can reason between tool calls, which are Claude's requests to run functions such as a stock lookup. It can also keep that reasoning from one conversational turn to the next.

A close model to follow is Anthropic's example "Build an agent that thinks across tool calls," which builds a small inventory agent with both behaviors: https://platform.claude.com/docs/en/build-with-claude/thinking/examples/think-with-tools-across-turns.